A law school's academic support director is deciding whether to point struggling students toward an AI study tool. Her worry is the obscure case that the tool half-remembers: a confident wrong holding could sit in a student's notes until finals.

The case-brief skill in the law-student plugin of Anthropic's claude-for-legal repository takes a stated position on this. It instructs Claude to err toward "I'm not sure — read it yourself" and not to invent. Its reasoning is that case briefs state holdings, rules and reasoning, and that getting those wrong turns the student's outline into a false map. In the skill's words, "A brief built on my guess and your good faith is worse than no brief." If Claude doesn't know a case well enough, the skill has it say so.